Rolling self-hosted Claude Managed Agents back to 0.16.x or earlier can break sessions that the newer release was serving, and the immediate fix is a new session. Some of the earlier sessions are recoverable. If each turn fails with `The block is bound to a different conversation` (Claude API) or `the model request failed with status 400` (other providers), the session can resume following your next upgrade, and the error is `model_request_failed_error`. A session that has ended, with no way to continue, reports `unknown_error`.